The receivables group of the BILL integration for Claude has two tools, `receivables_get_invoice` and `receivables_list_invoices`. Both are named for invoices, one of the four record types the Claude marketplace listing says Claude can search, alongside bills, payments and card transactions. Access through the BILL integration is read-only.